**List Service Account Workspace Members and archived workspaces**

List Service Account Workspace Members, the beta Claude API endpoint at `GET /v1/organizations/workspaces/{workspace_id}/service_accounts`, returns a 400 error when the workspace named in the path is archived. The memberships of an archived workspace can still be audited, but through a different route that starts from the service account:

```
GET /service_accounts/{id}/workspaces
```